**Q: I added up model time across my Claude API agent's calls and it's well short of the total the user waits. Where does the rest go?**

It goes to time outside the model. The approximate equation for a task is:

```
task time = calls × time to first token + output tokens ÷ output speed + everything else
```

You've accounted for the first two terms, which cover waiting for each response to start and then generating its tokens. The gap is "everything else". That term takes in tool execution, the network, queues, a compaction, a retry after hitting a rate limit, and your application's own processing. All of it counts toward the wait for the completed task. Time those pieces individually, since reducing time outside the model is one of the ways to shorten a task.